"I want a checklist for removing a model from testing," says the lead of a film-script feedback tool, who suspects that one premium Claude tier cannot be the cheapest option.

In a Claude API cost search over model tiers and effort levels, the cost-plausibility screen supplies that checklist. A tier moves out of the grid to the above-grid extension, where it serves as a quality probe instead of a cost candidate, only when the evidence is overdetermined. Both conditions must hold:

- No projection within the documented error band brings the tier's low-effort cell under the medium-effort cell of the next tier down. A bare point estimate is insufficient.
- No measured or reported token-economy evidence (smarter tiers spending fewer tokens per task) suggests that the tier closes that gap in this workload's regime.

If either condition is unmet or doubtful, the tier stays in the grid.